**When connector transfer totals are null or partial**

An organization that has a customer-managed encryption key receives null in place of connector file transfer totals. Null also appears on project-filtered rows, when none of the covered days was measured, and when the value is unreadable for that request. Totals can be partial too: counting starts on 2026-12-14, so a range with `starting_date` set to 2026-12-01 reflects only 2026-12-14 onward. These rules govern `connector_file_download_count` and `connector_file_upload_count`, which Claude Enterprise organizations read from `GET /v1/organizations/analytics/users` using the `read:analytics` scope.